**Claude Models on Google Cloud (Anthropic managed) quit working in one project right after someone pruned IAM bindings they didn't recognize. Our other projects are fine. Where should I look?**

Check whether the pruning touched the project's service agent. Enabling `claude.googleapis.com`, the service that serves the API, creates a service agent for that project, and its role grants must stay in place. Removing them stops Claude Models on Google Cloud (Anthropic managed) from working in the project. Also confirm that the identity making the calls still has `roles/claude.user` or `roles/claude.admin` on the project. Exclude the service agent's grants from future cleanups in every project where `claude.googleapis.com` is enabled.